Task budgets on Claude Platform on AWS are in beta through the Messages API, where they give Claude an advisory token allowance for an agentic loop. They support Claude Fable 5.2, Claude Fable 5.1, Claude Fable 5, Claude Opus 5.6, Claude Opus 5.5, Claude Opus 5, Claude Opus 4.8, Claude Opus 4.7, Claude Sonnet 5.6, Claude Sonnet 5.5 and Claude Haiku 5.5. No Claude Mythos model is listed for task budgets on Claude Platform on AWS.